Twenty user profiles is the most a page holds when you call the Claude API's beta endpoint `GET /v1/user_profiles` without choosing a size. You can lower that cap to a single profile or raise it as far as 100, but no higher. The setting that controls this page size is the `limit` query parameter. To request the largest page allowed:

```
GET /v1/user_profiles?limit=100
```